**Q: My browsing agent fetches page images all day. Does it matter which message they go in, as long as Claude sees them?**

It matters for cleanup. Return each generated or fetched image inside the `tool_result` of the tool that produced it. Server-side context editing on the Claude API can clear old tool results without any client edit, whereas there is no server-side way to prune an image that sits in a plain user turn.

On models with preserved thinking, such as Claude Fable 5.2, `thinking` blocks are checked against the earlier messages as you sent them, so removing an image yourself costs the reasoning after it. This placement is the second choice. Downscaling images before they're first sent ranks first, because it alone loses nothing.